**`--bare` in Claude Code**

The `--bare` flag starts Claude Code in a minimal mode so that scripted calls start faster. It skips auto-discovery of your hooks and of skills, custom commands, subagents, MCP (Model Context Protocol) servers, auto memory and CLAUDE.md. Skills in a directory that you pass with `--add-dir` still load. In bare mode Claude has access to the Bash, file read and file edit tools. The flag also sets `CLAUDE_CODE_SIMPLE`.

```bash
claude --bare -p "query"
```